Two colleagues disagree about a library-catalog assistant. One says its long prompt is no longer served from the cache, and the other insists the prompt never changed. Both could be right, since they are answering separate questions.

Claude Platform returns one signal for each. `usage.cache_read_input_tokens` shows whether the prompt cache was hit. The `diagnostics` field, produced by cache diagnostics on the Messages API, shows whether the request differs from the one before it, regardless of any hit. Reading them together shows where to look: a reported change points at the request, while low reads with no change point at a missing cache entry.

The pair means something only on turns that sent a real `previous_message_id`, the `id` of the prior response. In Python, with `prev_id` holding the value that was sent:

```python
if prev_id is not None:
    print(response.usage.cache_read_input_tokens, response.diagnostics)
```